**`bedrock:CountTokens` for the Claude apps gateway**

`bedrock:CountTokens` is the IAM action that lets the Claude apps gateway count input tokens on an Amazon Bedrock upstream. Grant it to the gateway's AWS principal on the foundation-model ARNs, alongside the invoke permissions. For the built-in catalog in US regions, that resource pattern is `arn:aws:bedrock:*::foundation-model/anthropic.*`. If the action is omitted, the gateway or Claude Code can send a billed model request to get a count.